Hard-coding a table of Claude models and their thinking modes is avoidable, since a program can ask the Models API instead. The field to read is `capabilities.thinking.types`, taking its keys one at a time. Error handling on the Messages API call should stay in place after the lookup, because a supported type can be refused for a separate reason. Claude Sonnet 5.5 illustrates this: it supports `"between_tools"`, yet returns a 400 error for it when effort is `xhigh` or `max`.